Dozens of services share one SPIRE deployment at a moving company, but only the quote-drafting service should be let through to the Claude API. Its developer first thinks of singling it out by hostname.

Workload Identity Federation (WIF) with SPIFFE offers a better handle. SPIFFE gives every workload a stable identity URI, the SPIFFE ID, shaped `spiffe://<trust-domain>/<path>`. The JWT-SVID spec defines the `sub` claim of a JWT-SVID, the workload's signed JSON Web Token, as that ID, so the claim means the same thing across SPIFFE implementations.

The developer looks up the ID of the quote service, for example `spiffe://prod.example.com/quote-drafter`, and writes an Anthropic federation rule in the Claude Console that matches it. The rule's `audience` matcher is set to `https://api.anthropic.com`. The service then presents its JWT-SVID to Anthropic's token-exchange endpoint.